**Annotated request: Claude web fetch without dynamic filtering, in Python**

This Messages API call, written with Anthropic's Python SDK, gives `claude-opus-5-6` the web fetch tool so that it can read a page.

```python
client = anthropic.Anthropic()

response = client.messages.create(
    model="claude-opus-5-6",
    max_tokens=4096,
    messages=[
        {
            "role": "user",
            "content": "List the main arguments in https://example.com/article",
        }
    ],
    tools=[
        {
            "type": "web_fetch_20260318",
            "name": "web_fetch",
            "allowed_callers": ["direct"],
        }
    ],
)
print(response)
```

**The call.** A request to `/v1/messages` that includes `web_fetch` is the case that the tool's data handling terms name. Those terms say eligible for zero data retention (ZDR), with restrictions for Covered Models, and not eligible for HIPAA.

**The `type` line.** Version `web_fetch_20260318` supports dynamic filtering, in which Claude runs code to trim fetched content before it enters the context window.

**The `allowed_callers` line.** This setting turns that filtering off. It belongs inside the tool definition, beside `type` and `name`, and its value is an array holding one string: `["direct"]`. It matters for data handling because `web_fetch_20260209` and later versions are by default not eligible for Legacy ZDR or EFS ZDR on account of dynamic filtering.

**The `print` line.** What the tool retrieved from the web comes back in the API response, in a `web_fetch_tool_result` block.

**What the code cannot control.** The site's publisher might keep data about the request, such as the fetched URL and request metadata, under its own policies. The tool's ZDR eligibility places no obligation on that publisher.